**Q: I've built a few agents and suspect a separate drafting sub-agent is overkill. Can I test that in the agent-sdk-workshop customer-support breakout?**

Yes, that is one of the experiments the breakout suggests. Remove the `writer` sub-agent from the component selection so that the main support agent drafts customer replies directly, then see whether reply quality drops. The experiment is posed as an open question, so judge it from your own outputs. A useful way to compare is to send the same drafting request with and without `writer`, such as the suggested test prompt "Draft a reply to T-1049 that's friendly but takes under 10 seconds to read." T-1049 is the simple self-serve question in the breakout's mock ticket queue.